A podcast-editing startup is content to let Anthropic host the safety records for its show-notes writer. Its developer has no wish to run a bucket, but he asks whether the startup can still pick the encryption key and decide who looks at flagged conversations.

The default "Anthropic managed" option suits this. It offers Claude's most capable models, Anthropic runs automated safety monitoring, and Sealed Safety Data (encrypted prompts, responses, and model reasoning) sits in Anthropic-managed storage.

Enterprise Data Controls covers the two choices on that option. Safety Cases, the flagged cases from monitoring, are reviewed by a small, specialized team at Anthropic or by the startup's own team. The data is encrypted with an Anthropic-managed key or with the startup's key. Such a workspace is not on Enterprise Frontier Safeguards (EFS, beta), because Anthropic stores encrypted copies of its prompts and responses.